Rafael sells hot sauce and posts on social media whenever he remembers, usually about whichever bottle is nearest. He wants a plan, a finished campaign and a feed that doesn't go silent.

Three skills (task instruction sets) in the Claude Small Business plugin cover those needs:

- `content-strategy` reads sales data, finds what's selling and what isn't, and drafts a content plan that pushes the winners.
- `canva-creator` builds the campaign from an approved brief: posting calendar, social designs, captions and email copy. Its default tools are Canva, HubSpot, Shopify and Square.
- `social-content-engine` keeps the social calendar full with on-brand posts in his voice, ready for approval.

Rafael needs a Pro, Max, Ultra, Team or Enterprise plan, and he runs a skill by typing `/` or describing the job. Generating designs may need a higher tier in the connected tool.